**Q: I'm a student whose project template builds with Gradle. The assignment says to call Claude from Java. How many things do I need to add to the build?**

One line brings in the Anthropic Java SDK, the library for calling the Claude API from Java:

```groovy
implementation("com.anthropic:anthropic-java:3.24.0")
```

Read the quoted string as three parts separated by colons: `com.anthropic` is the group, `anthropic-java` is the artifact, and `3.24.0` is the version. A second dependency comes into play if you reach Claude through a cloud platform. In that case you add the matching artifact, such as `anthropic-java-bedrock` or `anthropic-java-vertex`, beside this one at the same version.